Diego's contract summaries have two complaints against them: some ramble, and others leave out key terms. He has been rewriting the whole prompt from scratch each time. The Claude Cookbook guide "Summarization with Claude" (August 7, 2024) recommends a more targeted loop: refine the prompt to address a specific issue, such as conciseness or completeness. It also points to multi-shot prompting, meaning a prompt that includes several examples, which was a really good first attempt in the guide's own tests. Its advice is to incorporate multi-shot examples alongside the advanced summarization techniques to improve performance further. Among its best practices are using at least 2 examples, using guided summarization for domain-specific documents, and adding instructions like "don't preamble" to constrain Claude's output.